**Which pieces of Claude Managed Agents can I host myself?**

There are two: the sandboxes and the service.

Sandboxes are where an agent's tools run commands and work on files. A sandbox can be a container, a VM or some other isolated workspace.

The service covers the API, the agent loop, and the storage that holds agents, sessions and session history.

The option names tell you what you take on. With self-hosted sandboxes, the first part moves to you and Anthropic keeps running the service. With self-hosted Managed Agents, you host the service as well, so both parts sit on your infrastructure while the model runs at Anthropic or at a provider that you choose.